The Claude monthly recap, a usage summary for Free, Pro, Max, and Ultra plans, is generated from your chats and from sessions and tasks that run in the cloud. When one of the chats, sessions, or tasks behind a recap is deleted, the app hides that recap, and it is left out of your data export. An exception applies: in some cases a recap of a deleted chat, session, or task stays stored for longer, and it may appear in the export until it's removed.